For Google Cloud Storage buckets, `error.details.failed_checks` holds the instructions to follow after the Admin API's External Storage activate request fails a check. The response is a 400 error with `error.details.error_code` set to `storage_verification_failed`. Do what each `message` says. If you apply the setup again, wait 10 minutes, then resend the request. A `message` may tell you to create new External Storage, and in that case you activate the new one. External Storage is customer-owned storage for Enterprise Frontier Safeguards, which is in beta.